**Five mistaken assumptions about access to the Security posture page**

The Security posture page in claude.ai, headed **Security Center**, follows role rules that are easy to guess wrong.

**"I hold the role in our parent organization, so I can see the page here."** The role counts only when it is held in the organization itself. A member with no qualifying role in that organization cannot see its page.

**"Removing someone's page access changes what the Compliance API returns."** The Compliance API answers calls without checking any member's access to the page.

**"Read-only members see fewer comments."** Role has no effect on which comments appear. **Can view** and **Can manage**, the two settings in a custom role's **Security posture** row, both reveal all the comments an Owner is shown. Older comments that predate the member's access are included, as are colleagues' comments and "reasons" (comments on an accepted risk for an automatic control or an information-only control).

**"An Owner can push through a save that the page refused."** The page can decline to save an attestation because of its comment, and it applies those refusals regardless of role. An Owner meets the same refusal.

**"Only an organization owner can turn the page back on."** When the page is off, everyone with access sees **Security Center is off** in place of results, and members who rely solely on the **Security posture** row see a notice telling them to ask an organization owner. A Primary owner, or a member whose custom role carries **Owner access**, also has the **Turn on** button.